**Q: My quick screening run of Claude configurations is done. How aggressively should I prune?**

Lightly: remove clear losers only. A configuration (one mix of Claude model, effort and thinking) is dropped after the quick first pass of a latency search if either holds:

- It is under the quality bar by more than the margin you set in advance, for example the quality noise plus a few points.
- It is slower than another by more than the noise, with no better quality and no lower cost.

Noise is the gap between two side-by-side runs of your current setup. Cost is handled separately: a configuration measuring above your cost limit per task by more than the noise is marked "above your cost limit" and gets no full pass.